**How many characters do I get in the header of a SKILL.md?** *I generate Agent Skills from a script and plan to leave `description` blank as a placeholder for now.*

A blank placeholder breaks the rules. An Agent Skill's `SKILL.md` file must carry YAML frontmatter, the metadata block that identifies the Skill, and that block has two required fields:

- `name` holds at most 64 characters.
- `description` holds at most 1,024 characters and must be non-empty.

XML tags are forbidden in both fields, so have your script reject them in either value. Write real text into `description` from the first draft, saying what the Skill does and when to use it, and check both lengths before you write the file.